**Q: A refactor dropped our `anthropic-beta` header. Now link checks fail with 400 and unlinks fail with 404. Could one bug really cause both?**

Yes. In Claude Platform OAuth Linked billing, a Beta Service, the two calls report a missing beta header differently. The status check, `GET /v1/user_profiles/{id}`, answers `400`. The unlink endpoint, `POST /v1/user_profiles/{id}/unlink`, answers `404`. A complete unlink request looks like this, with your operator service account's access token in `ANTHROPIC_AUTH_TOKEN`:

```bash
curl https://api.anthropic.com/v1/user_profiles/uprof_01HV9Z/unlink \
  -H "authorization: Bearer $ANTHROPIC_AUTH_TOKEN" \
  -H "anthropic-version: 2026-10-21" \
  -H "anthropic-beta: user-profiles-search-2026-08-30" \
  -H "content-type: application/json" \
  -d '{"oauth_app_id": "clid_01ABcDeFgHiJkLmNoPqRsTuV"}'
```

If a `404` remains after you restore the header, check the ID: on either call, `404` can also mean that the user profile doesn't exist.